Daniel, a sales engineer, wants to ask Claude how his company's product code works before a prospect call. He needs to find out whether his company can get this, where he would ask, and whether he can turn it on himself.

The feature is read-only GitHub access for Claude Tag, which lets people ask Claude about a GitHub repository without letting Claude change it. According to Anthropic's changelog of December 7, 2026, it is available on Team and Enterprise plans, so Daniel's company must be on one of those two. Slack is where it is used, and his sales channel is one place he could ask. Setup falls to admins, which means Daniel, who isn't one, asks his admin to choose Read-only for the repository in Organization settings > Claude Tag > Claude's access.